**Party subpoena**

A party subpoena, in the `subpoena-triage` skill of Anthropic's litigation-legal plugin (claude-for-legal repository), is one where the company is itself a party to the litigation. The skill tells Claude to treat it as discovery, not as an inbound item, since it should map to an existing matter. Claude checks whether the case caption matches a matter in `_log.yaml`, the plugin's matter log. If it does, the subpoena is routed to that matter's workflow and the triage is only informational.